Nadia, a research assistant, is assembling slides for a lab meeting. She has been taking screenshots of the charts Claude made from her team's gene expression data and retyping numbers from the summaries, because she assumed the results could only be viewed in the chat.

The files Claude creates during genomic analysis are fully editable, so the screenshots and retyping are unnecessary. Nadia can download the heat maps, pathway comparisons, and summary documents, then continue working on them in her preferred tools.

Her workflow becomes short. She uploads the CSV or TSV expression data, asks Claude for the heat map and pathway comparison, downloads the files it generates, and makes her edits in the programs she already uses.